**Reading Cowork sessions begun on web or mobile**

To read a Cowork session that a user started on claude.ai web or mobile, list sessions with `GET /v1/compliance/apps/sessions/remote`, then fetch one transcript with `GET /v1/compliance/apps/sessions/remote/{session_id}/messages`. An existing Compliance Access Key carrying the `read:compliance_user_data` scope authorizes these calls, just as it does for the local endpoints that serve sessions run on users' machines. These routes are the remote session endpoints of the Compliance API, a Claude Enterprise beta from August 3, 2026, until August 26, 2026.